**PagerDuty Pre-Commit Risk Score and active incidents**

PagerDuty Pre-Commit Risk Score can be run before committing changes to a production service:

```
/risk-score
```

In that situation the plugin checks whether the service has any active P1/P2 incidents. If the pending changes touch code related to the ongoing incident, it issues a warning. PagerDuty describes this as helping developers avoid making things worse during an outage.